**Q: Which parameters give me two weeks of day-by-day cost for each person in Claude Enterprise? I'm hunting for usage spikes in Python.**

Call the cost endpoint of the Usage and Cost Analytics API with daily buckets, restricted to users and grouped by actor:

```python
client = anthropic.Anthropic()

cost_rows = client.beta.organization.analytics.cost.list(
    starting_at="2026-06-09T00:00:00Z",
    ending_at="2026-06-23T00:00:00Z",
    time_bucket_width="1d",
    actor_types=["user_actor"],
    group_by=["actor"],
    limit=1000,
)
```

The two dates span the trailing 2 weeks, and `time_bucket_width="1d"` splits the cost by day. A member gets a row only for days on which they had usage. Results are paginated, so read every page before analyzing anything, or some members' series will be incomplete. The Admin API key needs the `read:analytics` scope.